**Q: I tried `spend_limits().create(...)` and then `spend_limits().update(...)` in the Anthropic Rust SDK, and neither exists. How do I put a spend limit on my organization?**

The method is called `set`. In the Anthropic Rust SDK, you write an organization spend limit with `client.beta().organization().spend_limits().set(...)`, passing a `SpendLimitSetParams` value. It sends `POST /v1/organizations/spend_limits`, and awaiting it returns a `BetaSpendLimit`.

```rust
// params: SpendLimitSetParams
// awaiting returns BetaSpendLimit
client.beta().organization().spend_limits().set(params).await
```

You couldn't find `create` or `update` because the `spend_limits()` resource has neither. Its four methods are `retrieve`, `list`, `delete` and `set`. The resource is in beta, which is why the call chain begins with `client.beta()`.